Stripping is what a current-turn-only model, such as Claude Haiku 4.5, does to earlier thinking blocks on the Claude API. The trigger is a user message that isn't a tool result. Once stripped, thinking from earlier turns takes up no room in the context window, doesn't count toward `max_tokens` and isn't billed. A tool result alone does not set off the strip.